Mei's platform team moves its trace server to a new address now and then. With the address written into the add-in manifest for their gateway deployment of Claude in Microsoft Office, every move means editing that file. She would prefer a small service of her own to hand out the address when the add-in opens.

A bootstrap endpoint does this for direct provider deployments of Office agents (Amazon Bedrock, Google Vertex AI, or a gateway). It is a JSON endpoint that the organization hosts and that the add-in calls at startup. To supply a custom OpenTelemetry collector, the endpoint includes the keys in its response body:

```json
{
  "otlp_endpoint": "https://otel-collector.your-domain.com",
  "otlp_headers": "Authorization=Bearer <token>"
}
```

`otlp_endpoint` is the collector's base URL, and the authentication headers in `otlp_headers` are optional. Mei points the add-in at her service with `bootstrap_url`. Its response overrides values from the manifest or Entra claims.